**`claude respawn <id>` for a session without a transcript**

The `claude respawn <id>` command starts a stopped Claude Code background session fresh. It is the recovery for the error "This session has no saved transcript", which appears when you attach to a backgrounded session that has nothing to resume. Take the ID from the error message, which ends with the command for that session:

```text
claude respawn <id>
```

As an alternative, go to agent view, where background sessions appear as rows, and press `Enter` twice on the session's row.